**Blank blocks in the response log**

While debugging a robotics-simulation coding agent, a developer prompts Claude Opus 5.6 to report its progress and then inspects the raw Claude API responses. Brief notes show up fine, but she also finds `thinking` blocks with nothing in them, and some longer status reports seem to be missing. She suspects a parsing bug.

Her parser is probably fine. Claude Opus 5.6 delivers progress in two block types:

- The plan and most short updates come as `text` blocks.
- Updates longer than a sentence or two come as progress-update `thinking` blocks, which are empty by default.

An interface that renders only `text` blocks therefore misses the longer updates. To fill them, she can send `thinking: {"type": "adaptive", "display": "updates"}` with the `thinking-display-updates-2026-08-18` beta. Each progress-update block then holds a summary of its update.